A developer of an inventory-reconciliation product lists four wishes for the agents: vet tool calls in advance, hide secrets from the agent, restrict network destinations, and learn afterward about risky behavior. The agents run on self-hosted Claude Managed Agents, and the developer wonders whether a homemade wrapper has to do all of it.

Each wish maps to a control:

- **Permission policies** decide each tool call before it runs.
- **Credential vaults** keep credentials out of the agent's prompt and sandbox.
- The **egress gateway** limits the hosts that sandboxes can reach.
- **Risk detection** has Claude review sessions daily and report risky behavior.

Risk detection can be used together with the other three. It can report an act that they let through, such as an allowed tool call that sent a customer list to an outside address.